**Briefing: the Krisp plugin for Claude**

Krisp appears among the plugins in the Claude Marketplace on claude.com, at claude.com/marketplace/plugins/krisp. The entry sums up its purpose in one line: "Add your meetings context via transcripts and notes." The material it brings to Claude is therefore the record that meetings leave behind, in the form of transcripts of what was said and the notes that go with them. The page carries an "Add to Claude" button, which opens in a new tab.

The Marketplace listing also describes what the connection is meant to achieve. In its words, the plugin lets a user "Connect your meeting history to AI tools so past decisions, action items, and conversation context are easy to find and use." Three kinds of content are named there: decisions made in earlier meetings, action items, and the context of the conversations themselves. This is the listing's own claim about the plugin.

A tool, in this setting, is a named operation that a plugin makes available. Krisp provides seven of them:

- `date_time`
- `get_multiple_documents`
- `get_user_preferences`
- `list_action_items`
- `list_activities`
- `list_upcoming_meetings`
- `search_meetings`

Three of the names begin with `list_`, two begin with `get_`, one begins with `search_`, and `date_time` stands apart from these patterns. The Marketplace page gives the tools by name only.